Quality noise plus a few points is an example of how far under the quality bar a Claude API configuration, one combination of model, effort and thinking, may score before the quick first pass drops it. That margin is written down ahead of any comparison, along with the subset of tasks the quick pass uses. Both sit in the rule that also names the test for a real difference in seconds, which is rule 4 of a measured latency search.